Calling a US-region endpoint of Claude Platform on AWS doesn't establish where the model does its work. The region that a workspace is bound to selects the gateway endpoint and scopes IAM, CloudTrail and billing on the AWS side, while inference location is a separate setting. A developer fixes it either by configuring a default geography on the workspace or by sending the `inference_geo` parameter with every request, which Claude 4.6 and later models support.